# Troubleshooting: chats are missing after moving a personal Claude account to an organization

**Symptom:** You migrated a personal Claude account into a Team or Enterprise organization, and some conversations don't appear.

**Start with timing.** A migration usually takes a few minutes and ends by signing you out on all your devices. Sign in again with the same email address. The chat list can take a little while to fill in, but searching by chat title works right away, so try a title you remember.

**Claude can't find a past chat.** The first time Claude searches your past chats in the new organization, it rebuilds its search index and might not find everything at first. If chats still seem to be missing, sign out, sign back in, and search again.

**If an item never shows up, consider these causes:**

- *The chat was too large.* Chats too large to move are left behind while the others move. The last screen before you confirmed gave the number.
- *The chat belonged to a project on the new version of projects (beta).* Those projects and their chats don't move. Where Anthropic had switched one of your projects to the new version, only the earlier version moves, arriving as an archived project with the chats from before the switch. Other projects do move with their instructions and files, including projects created through or used with Cowork.
- *It was a Cowork task in the cloud.* Such tasks, scheduled ones included, don't move. They're listed beside chats and easily confused with them. On Pro, Max, and Ultra plans, tasks started since October 6, 2026 run in the cloud even in Claude Desktop. Their files and outputs have to be downloaded before migrating.